**Q: Is there a quick way to sort incoming NDAs with Anthropic's legal plugin?**

Use `/triage-nda`, a command in Anthropic's Legal Productivity Plugin from the `anthropics/knowledge-work-plugins` GitHub repository. It rapidly pre-screens an incoming NDA (non-disclosure agreement) against standard criteria. You paste the text or upload the document after running:

```
/triage-nda
```

Each NDA lands in one of three categories. GREEN means standard approval, so it can be routed for signature. YELLOW means counsel should review specific issues. RED means significant issues that need full counsel review. The plugin assists with legal workflows but does not provide legal advice, and its README says licensed attorneys should review AI-generated analysis before it is relied on for legal decisions.